**Four business types compared in the tax-season-organizer skill**

How a business is organized determines the route its income takes to a tax return. The tax-season-organizer skill, part of Anthropic's Small Business plugin, compares four types in its reference material on quarterly estimated tax calculations, which is written for the 2025 tax year.

**Sole proprietor or single-member LLC.** Income is reported on Schedule C and flows into the owner's personal 1040. Self-employment (SE) tax applies.

**Partnership or multi-member LLC.** Income arrives through Schedule K-1 and also ends up on the personal 1040. SE tax applies here too, on earned income.

**S-corporation.** Income reaches the 1040 in two forms, as W-2 wages and as K-1 distributions.

**C-corporation.** The business files a separate corporate return. SE tax does not apply, and payroll taxes apply instead.

Three of the four types therefore lead to the personal 1040, and the C-corporation is the one with a return of its own. The first two types match the skill's general statement on SE tax, which names sole proprietors, single-member LLCs and partners as those it applies to. They differ in the form that carries the income, Schedule C for the first and Schedule K-1 for the second.

An owner may not say which type describes the business. For that case the skill sets a default: Claude is to assume a sole proprietor unless the user specifies otherwise, and it must always state that it made this assumption. The plugin does not provide tax advice, and its outputs should be reviewed by the owner and, where appropriate, a qualified professional.